**Decision guide: which key to use for Get Plugin**

Get Plugin (`GET /v1/organizations/plugins/{plugin_id}`) reads one Plugin through the Claude API's Plugins API, which exists for Claude Enterprise organizations only and not for Claude Platform (Claude Console) organizations or those with HIPAA readiness enabled. The accepted credentials are these:

| Key type | Scope | Condition |
|---|---|---|
| Admin API key | `read:plugins` | None stated beyond the scope |
| Admin API key | `read:org_audit` | None stated beyond the scope |
| Compliance Access Key | `read:compliance_org_data` | Accepted only while the Compliance API is enabled |

**Is the Plugin in the organization where the key was created?** Any of the three can read it.

**Is the Plugin in a child organization of a parent?** One option is a key that reaches across organizations. It needs the `read:org_audit` or `read:compliance_org_data` scope, and it must have been created for all of the parent organization's linked organizations. With such a key, the `organization_id` query parameter selects a child of that parent to read in place of the organization the key was created in. Supply the child's UUID or its `org_`-prefixed ID.

**Can a `read:plugins` key do the same?** No. Every key that does not meet both conditions, scope and parent-wide creation, may pass only its own organization's ID as `organization_id`, and another organization's ID returns a 404.

**Does the key lack an organization of its own?** Then `organization_id` is mandatory on each Get Plugin call.